A houseplant care text line switches to Claude Haiku 5.5. Ravi, who maintains it, assumes that when the model declines a subscriber's question, the platform will quietly hand it to another model. In testing, a declined question comes back with no second attempt.

Claude Haiku 5.5 (`claude-haiku-5-5`) has no server-side fallback, meaning the platform doesn't retry its refusals on another model. Ravi's own code has to notice `stop_reason: "refusal"` and resend the request. With the Python SDK:

```python
client = anthropic.Anthropic()

for model in ["claude-haiku-5-5", "claude-sonnet-5-5"]:
    response = client.messages.create(
        model=model,
        max_tokens=1024,
        messages=[{"role": "user", "content": "How do I get rid of spider mites?"}],
    )
    if response.stop_reason != "refusal":
        break
    details = response.stop_details
    if details and details.category == "reasoning_extraction":
        break
```

The second check stops the loop on a `reasoning_extraction` refusal, which needs a different prompt. If both models decline, the text line sends wording of its own.